**When Claude Code can't see your browser extension**

You installed the Claude in Chrome extension, yet Claude Code doesn't detect it. Three conditions are worth ruling out first: the extension may be missing or disabled (look in `chrome://extensions`), Claude Code may be outdated (`claude --version` shows which version you have), or Chrome may not be open. With those confirmed, the way to re-establish the link is the "Reconnect extension" option in the menu of Claude Code's `/chrome` command. Should the problem remain after reconnecting, close and relaunch Chrome and Claude Code alike.